Two things must never be persisted in the bundle of an Electron app that uses the Zoom Meeting SDK: the SDK secret and the logic for signing the JWT (JSON Web Token). Generating that token is the backend's job, and the Electron client receives the finished result. The rule is one of the guardrails in the Meeting SDK Electron authentication pattern of the partner-built Zoom plugin, in Anthropic's knowledge-work-plugins repository.